**Our shop schedules posts in an app that the canva-creator skill never mentions. Am I stuck with only the connectors it names?**

No. The canva-creator skill, part of Anthropic's Small Business plugin in the anthropics/knowledge-work-plugins repository, turns an approved content brief into a campaign using connectors (links to outside tools) such as Canva and HubSpot. It describes the connectors it names as "the tested paths, not a wall." When an owner wants the campaign flow to use a tool that isn't connected or isn't listed, the skill instructs Claude to offer `build-connector`, a separate skill that sets up the connection. Tell Claude which tool you want in the flow, and that offer is the step the skill prescribes.